**Q: Tomorrow I'm changing the provider on our self-hosted Claude Managed Agents server to `gateway`. Our config has `inference.model_fallback` in it. I figure the server just ignores settings that don't apply, so I can leave it?**

Remove it before you switch. The `gateway` provider doesn't accept `inference.model_fallback`, and a self-hosted Claude Managed Agents server won't start with a setting that `gateway` doesn't accept.

`inference.model_fallback` is only one example, so check the rest of your configuration against the settings that `gateway` rejects and delete any others that you find. Do the cleanup first and change the provider second. If the goal of the move is to turn off streaming, you also need to raise your read timeouts and set `inference.gateway.streaming` to `false`.